**SDK toolsets for browser and computer use (beta)**

The SDK toolsets for the browser use tool and the computer use tool are beta classes that first shipped on October 7, 2026, in TypeScript SDK 0.132.0 and Python SDK 1.12.0. A developer subclasses one of them and implements one method per tool, wired to their own browser or desktop automation. The SDK takes over three jobs: running the tool loop, applying the URL and file policies the developer sets for the browser, and running the developer's approval callback.